**AWS SSO, `az login` and Claude Security scans on Linux**

Someone on Linux who authenticates through AWS SSO, an AWS profile, `az login`, or Application Default Credentials should run a Claude Security plugin scan inside a Claude Code session, not from the shell. The shell route is open when you sign in with a Claude Code login, with the active `gcloud` account, or with a provider access key, API key, or token held in environment variables. Those are the methods that the sandbox of the `claude-security` command supports.